**Q: When Rowan cancels a subscription for someone, is the AI figuring out the website from scratch every single time?**

No. Rocket Money automated routine Rowan tasks as deterministic code, with an agent on hand to repair that code. Chase Adams, VP of AI Engineering at Rocket Money, explained it using cancellations: "A cancellation should be codified into a procedure a computer runs over and over until it breaks, usually because a website changed." When that happens, an agent steps in, works out where the procedure broke, self-heals the process, and turns it back into code that can run on autopilot again. The agent's job in this pattern is the repair, and the code handles the repeated runs.